A real-estate platform's developer wants to count how often staff prompts reach Claude unscreened because the scanning service was slow. During a trial run he knows the service timed out, but he finds no individual records of it.

With Claude Enterprise Inference hooks, where your AI security server returns allow or deny verdicts, a request that proceeded without inspection appears in the Activity Feed only while **Enforce verdicts** is on and **Mode** is **Allow the request**. His trial used **Shadow mode**, where a deny blocks nothing. Under **Shadow mode** or **Block the request**, failed requests aren't recorded individually.

When such records are written, each gives one of three reasons:

* `endpoint_timeout`: the call to your server timed out.
* `endpoint_error`: any other problem calling your AI security server.
* `internal_error`: a failure on Anthropic's side.